A voicemail-greeting service for small shops has two awkward operations on its internal MCP (Model Context Protocol) server. One rejects unknown shop IDs with a tool error. The other returns the recorded greeting as audio. The developer wonders what the agent sees in each case when a Claude Managed Agents (beta) self-hosted sandbox worker serves them as custom tools.

Both arrive as errors. When the MCP server reports a tool error, the worker posts an error tool result, which the model can react to. The audio case is less obvious, since the server considers that call a success. Some MCP content has no tool result equivalent, including audio blocks and resource links, and such content also surfaces as an error. A greeting returned as an audio block, or as a resource link to the file, therefore shows up as a failed call.